Having decided that his gadget's link to the Claude desktop app should be encrypted, a hobbyist named Olu opens his Bluetooth stack's settings and finds many options. He wants to know which ones to change.

The Hardware Buddy BLE protocol reference, REFERENCE.md in anthropics/claude-desktop-buddy, recommends that devices require **LE Secure Connections bonding**. It names two settings.

First, mark the characteristics of the Nordic UART Service (NUS), the serial-over-BLE service that the protocol runs on, as encrypted-only. Do the same for the TX CCCD, the configuration descriptor of the TX characteristic that the device uses to notify the desktop. Second, advertise DisplayOnly IO capability; during pairing, the device displays a 6-digit passkey for the user.

This is a recommendation, since the desktop app also connects to unencrypted devices. The reason for it is that transcript snippets and tool-call hints cross the link, where they can be sniffed if it's unencrypted.